`subject_prefix` on a Workload Identity Federation rule for the Claude API accepts a trailing `*`, which handles Idira Secure Workload Access SPIFFE IDs that end with a pod or container name. Replace that final part with the wildcard:

```
spiffe://prod.example.com/k8s-nodegroup/ns/my-namespace/sa/my-service-account/*
```

Every workload whose SPIFFE ID starts with the prefix gets access. Keep the `/` before the `*`, because without it the rule also matches `my-service-account-2`.